A classifier built on the Claude API can post a high score on a skewed test set even if it does little more than predict the most frequent label. Readers can judge such a score only if they see what that trivial strategy would earn. For this reason, classification-style evals should have their label distribution examined and their majority-class baseline printed beside each model's result. Claude Platform's eval health checklist files this requirement under class balance.